**Is there a way to keep Claude from reading our Microsoft 365 files that are tagged with certain Purview labels?**

Yes, on Claude Enterprise plans. On November 18, 2026, Anthropic announced a public beta in which an organization picks Microsoft Purview sensitivity labels, and Claude won't read the content of Microsoft 365 files and email that carry those labels. Anthropic describes the block as working on a best-effort basis, so it is not a guarantee that labeled content is never read. The feature covers both files and email, and the organization decides which labels go on the blocked list.